`autoMemoryEnabled` is a Boolean Claude Code setting that switches auto memory on or off. It defaults to `true` and can go in user, project, local or managed settings. With the value `false`, Claude does not read from the auto memory directory and does not write to it.

```json
{
  "autoMemoryEnabled": false
}
```

The `/memory` command offers the same toggle during a session and saves the choice as this key in your user settings. For a single session, the `CLAUDE_CODE_DISABLE_AUTO_MEMORY` environment variable takes precedence over the key.